The Tasks and Events Working Group of the Model Context Protocol (MCP) has three active work items in its charter. The first is Tasks stabilization and core protocol promotion, which concerns the `io.modelcontextprotocol/tasks` extension for durable asynchronous execution. The second is SEP-3415, the Events Extension specification. The third is a reference implementation in Tier-1 SDKs. Each item is tracked by status, target date and champion, although some of those fields are blank or marked TBD.